**Thinking stripping, before and after: a weather lookup**

Thinking stripping drops earlier reasoning blocks on models that by default keep only the turn in progress: Claude Haiku 4.5 and, on platforms that still serve them, Claude Sonnet 4.5, Opus 4.1, Opus 4 and Sonnet 4. An application sends this:

```text
User:      What's the weather in Paris?
Assistant: [thinking 1] [tool_use]
User:      [tool_result, cache breakpoint]
Assistant: [thinking 2] [text]
User:      [text, cache breakpoint]
```

The last message is text, not a tool result, so the Claude API processes this:

```text
User:      What's the weather in Paris?
Assistant: [tool_use]
User:      [tool_result, cache breakpoint]
Assistant: [text]
User:      [text, cache breakpoint]
```

All five messages and both prompt cache breakpoints remain, and both thinking blocks are gone.